A cloud administrator named Tomasz filled in an AWS profile and a credential script in the Enterprise Admin Console. Most laptops picked up the values in Claude Code, but a contractor's laptop behaved as if those fields were empty.

Claude Code applies certain console values only on a computer that accepts the organization's commands:

- `hooks` and `statusLine` in the JSON on the **Claude Code** page
- **Helper script**
- **AWS profile name**
- **AWS config directory**
- **GCP credentials file path**
- **OTLP headers helper script**

Tomasz should check whether the contractor's laptop accepts his organization's commands. It does if its managed settings name the organization in `forceLoginOrgUUID`. Without that entry, it accepts them in a user account only if no other organization's commands ran in that account in the last 30 days.